To shrink its requests to Claude Fable 5.2, a chess-coaching app deletes some past thinking blocks. It keeps the reasoning from the opening and the latest move and drops the middlegame reasoning. The Claude API responds with a 400 error.

The prefix check, which validates returned thinking blocks on models with preserved thinking, requires those blocks to form an unbroken run. They aren't compared as content. However, each block sent, other than the first, must follow the same previous thinking block that it followed when Claude produced it. With blocks 1 through 4, sending 3 and 4 satisfies this rule, as does sending 1 and 2, or none. Sending 1 and 4 fails, because block 4 originally followed block 3. The app can leave out the oldest blocks, the newest, or all of them, but not one in between.